**Does a brand-new model get any special handling when `inference.provider` is `gateway`? I maintain the settings for our self-hosted Claude Managed Agents servers and want to get ahead of the next launch.**

There is no special handling. The `gateway` value sends model calls to a model gateway that you run, and under it every model has to appear in the `model_map` setting. A model newer than your server's release follows that same rule: add it to `model_map`, then restart your servers.

Don't reach for `model_id_overrides`, which is the step for the `vertex` and `foundry` providers. Note also that `system.message` events are off by default for a newer model under any provider, including `gateway`.